Reporting one Claude project's spend both by cost center and by client matter is possible: the project carries a `cost_center` tag and a `client_matter` tag side by side, and it can hold as many as 16 separate tags. Dividing that spend between two cost centers is not possible, because a tag has room for only one value on a given project. These rules govern project tags, a feature available in beta on Claude Enterprise plans.